How far back can an organization look? Two limits answer that in Anthropic's Compliance API. Records are kept for 6 years, and recording only began on first enablement of the Compliance API, with no later fill-in of what came before. An entry dated ahead of that enablement is still possible for organizations enrolled in Access Transparency, whose events are captured with the API switched off. These rules govern the history of the Activity Feed.